In a Claude Enterprise organization whose membership is managed by an identity provider over SCIM, removing a person has to happen in the identity provider itself; an API removal comes back with status 400. People with an administrative role (`owner`, `membership_admin`, `primary_owner`) are likewise out of reach of API removal. An offboarding script meets both limits when it calls the Admin API endpoint `DELETE /v1/organizations/users/{user_id}`.